Measurement decides when to leave the usual levels on Claude Opus 4.8 and Claude Opus 4.7. Going up to `max` requires evals that reveal measurable headroom at `xhigh`. Going down to `medium` suits cost-sensitive workloads on Claude Opus 4.7, while Claude Opus 4.8 should drop to `medium` or `low` only once evals prove that quality holds there. For most workloads that depend on intelligence, `high` is the floor. These are values of the effort parameter, which trades response thoroughness against token efficiency.